Developers adding an instruction late in a Claude conversation usually want two things together: continued cache reads on the turns already sent, and the handling of a system instruction instead of that of ordinary user text. The Messages API provides both when the instruction is appended as a message with `role` `"system"`, because nothing earlier in the prompt changes and the following request can reuse the cached prefix. The feature is named mid-conversation system messages and requires a supported model, for example `claude-sonnet-5-6`.